A detection engineer at a media company has a long list of attacker techniques her tools miss, and only enough time this quarter to cover a few. Her company runs AI agents with their own identities, and she needs to know where to begin.

Her list uses MITRE ATT&CK, the standard vocabulary of attacker techniques that most detection tools already share. Anthropic's Zero Trust for AI agents guide says to prioritize ATT&CK coverage for two areas: lateral movement and credential access. The reason given is that these are where AI-accelerated attackers will get the most leverage from compromised agent identities. Following the guide, she moves techniques in those two categories to the top of her backlog and schedules the rest behind them.